**One-bundle rule for AWS roles and token endpoints in Claude Tag**

An AWS role, or an authorization server's token endpoint, can be connected in only one bundle in Claude Tag's **Federated agent access**. A bundle is a set of connections that admins apply to channels. Reaching more channels with the connection means applying that bundle in more places, not connecting it a second time. Moving an AWS role to a different bundle takes two steps: delete the connection from its current bundle, then connect the role again from its own dialog and pick the new bundle.